**My delete call won't work on an active session, and what should I grab first?**

*I tried to remove a Claude Managed Agents session in the middle of its work and couldn't. Before I retry, is there anything I'd lose?*

A session whose state is `running` cannot be deleted, which explains what you hit.

When you do delete a session in Claude Managed Agents (beta), two things go with it: the session history and the files the session produced. Save what you need beforehand:

1. Read the session's events with the events API and copy them to your own logs.
2. Download any produced files you want to keep.
3. Delete the session once it is no longer `running`.